The value `2026-10-21` appears as a header in Anthropic's example curl request that adds a User to an RBAC Group through the Claude API:

```bash
-H 'anthropic-version: 2026-10-21'
```

It is the value of `anthropic-version`, a string header that the Add RBAC Group Member endpoint accepts and marks as optional. Claude Enterprise organizations are the only ones that can call this endpoint, as with the rest of the RBAC Groups API.